**Q: Initiating-coverage skill, final report: the whole income statement goes in, correct? Not a trimmed version?**

Correct. Task 5 (Report Assembly) of the initiating-coverage skill, in Anthropic's financial-services GitHub repository, tells Claude to extract the entire Income Statement tab of the Excel financial model, 40-50 rows, and rebuild it as a Word table.

Every year column is kept. The workflow shows historical years 2020A-2024A followed by projected years 2025E-2029E, so projections appear even though the table sits under the heading 'Historical Income Statement'. All line items are to be included, among them Revenue, COGS (cost of goods sold), Gross Profit, Operating Expenses, EBITDA and Net Income.